**Q: Claude's first try at my presentation is close but not right. Start over in a new chat?**

There's no need to. Work iteratively in the same Claude.ai conversation and be specific about what you want changed. Based on your feedback, Claude can regenerate sections, adjust color schemes or restructure content. "Make it better" doesn't say what to change, while a precise request does, for example: "Regenerate the implications section, switch the deck to a muted color palette, and move the sleep quality chart ahead of the discussion." Since Claude can make formatting errors on slides, also ask it to verify that no text or elements overlap after the changes.